**Can I choose where my Claude Developer Platform requests are sent?**

I've built on the Anthropic API for a while and would like to pick the location myself instead of taking the default.

**Answer:** Yes, Claude Developer Platform users can select their traffic routing location. Without such an instruction or another agreement, Anthropic may route traffic to select countries in the US, Europe, Asia and Australia. Two caveats come with the choice. First, Anthropic notes that data is stored in the US. Second, Anthropic may also process data for internal processes, such as safety-related review, product support or incident response, in countries where Anthropic or its affiliates operate.